"If I hand it the whole job, will it go off and do things without checking with me?" Priya, a marketing manager, asks this before giving Claude her campaign results to turn into five slides.

Her company uses unified Claude on Claude Enterprise, where chat and Cowork are a single experience and Claude can run a bigger task itself. The default draws a line at Claude's cloud workspace. Inside that workspace, Claude works on files and code on its own, so it can process her results and build the deck without stopping for permission. For most actions outside the workspace, Claude asks first. The word is "most", so not every outside action brings a prompt. Priya reviews what Claude makes before she uses or shares it.

Whether she can change this default isn't up to her alone. Her organization decides whether users can change that behavior.